After every upgrade, a developer on a museum audio-guide agent runs a hand-written list of grant statements. One database role performs the migrations, a different role runs the servers, and she keeps the second role's privileges current herself.

A self-hosted Claude Managed Agents server with `store.backend: postgres` can take over that chore. `store.migrate_grant_to` (`CMA_STORE__MIGRATE_GRANT_TO`) names the role that the servers use when a different role runs the `migrate` command. Each migration then grants the servers' role the privileges that it needs. The setting has no default. With a server role called `guide_server`:

```yaml
store:
  backend: postgres
  migrate_grant_to: guide_server
```

Kubernetes installs do this differently. There she sets the Helm chart's `migrate.grantTo` value instead of the server setting.